**Users upload images directly, and our app has a hard maximum. Can a clever eviction scheme make that invisible to preserved thinking?**

No scheme makes it invisible. Preserved thinking on the Claude API checks that the conversation before a replayed `thinking` block is unchanged, and removing media from an earlier user turn changes it. Each time you cross the cap and strip, you edit the history, which is diagnosed as `media_stripped`.

If the cap on user-turn media is truly unavoidable, do two things. Make the strip deterministic, so the same history always produces the same result. Then strip down to the cap minus some headroom instead of to the cap itself, which leaves room for new uploads before the next crossing. Accept that each crossing is still an edit.